**Q: I'm new to Claude Code. A coworker's editor shows Claude's last answer when they press Ctrl+G. Where is that switch? I couldn't guess its name.**

Run `/config` in Claude Code and look for the row **Show last response in external editor**. That row corresponds to the key `externalEditorContext`, which is off (`false`) by default. When it is on, the external editor that `Ctrl+G` opens starts with Claude's previous response as `#` comment lines, which are stripped when you save.

You can also enable it by hand in `~/.claude.json`, the global config file:

```json
{
  "externalEditorContext": true
}
```

Take care to choose that file. If you put `externalEditorContext` in a `settings.json` file, Claude Code ignores it and the buffer keeps opening with only your prompt.